**Q: I've written proofs where a key step is one tidy line and I get nervous that it's too neat. Does the math-olympiad plugin have anything for that?**

It does: verifier pattern #40. The math-olympiad skill in anthropics/claude-plugins-official has its verifier agents, which attack proofs using numbered failure patterns, ask whether any step is a "one-line lemma". For such a step, the verifier extracts the general form of the lemma and looks for a 2×2 counterexample to it. A false general form is not the end of the check. If the general statement fails, the verifier is told to find what special structure saves this particular instance. The skill lists the same move, extracting the general lemma from a short proof, among its five things that change outcomes.